To combine several PDFs into one file in Python, all of their pages are collected in one writer object, which is then saved once:

```python
from pypdf import PdfWriter, PdfReader

writer = PdfWriter()
for pdf_file in ["doc1.pdf", "doc2.pdf", "doc3.pdf"]:
    reader = PdfReader(pdf_file)
    for page in reader.pages:
        writer.add_page(page)

with open("merged.pdf", "wb") as output:
    writer.write(output)
```

Each input gets its own `PdfReader`, while the writer is created only once, before the loop. The destination `merged.pdf` is opened with mode `"wb"`. This is the pypdf merge example in `skills/pdf/SKILL.md`, the `pdf` skill in Anthropic's anthropics/skills repository.